A volunteer event coordinator exports her Claude data and finds a link to a seating planner she built as an artifact. She saves the link in her notes as a backup and forwards it to her brother, who can't get it to open.

An artifact link from a Claude data export opens only for someone signed in with an active Claude account that has access to that artifact. Her brother's trouble fits that rule: without such an account, the link gets him nowhere. The link also won't open if the artifact is no longer available, so storing it doesn't preserve the planner.

To hold a copy of her own, she signs in with her account, opens the artifact, and then exports or downloads it, provided that option is available.